A shop's messaging agent has a function that texts customers. One customer receives "Your order will arr" and nothing more. The developer is puzzled, because the call passed a home-made check against the function's schema before it ran.

A match with the schema doesn't prove the call was finished. With strict tool use on the Claude API (`strict: true` on a tool), a response can keep a cut-off call if it matches the schema. This can happen at a stop sequence, a refusal or the context window limit, and a value in the kept call can be incomplete.

The dependable gate is `stop_reason`, the field that says why the response ended. In Python, with `response` from `client.messages.create`, tools run only on `tool_use`:

```python
should_run_tools = response.stop_reason == "tool_use"
```